**Escalations from Anthropic's buying agent as feedback**

Anthropic's buying agent explains its reason each time it passes a buyer to a sales rep, and the sales team treats every such escalation as feedback. Carl Johnson, a sales development leader at Anthropic, wrote that early on, most of the reasons were things customers couldn't yet do on their own with Anthropic's self-service products. Those reasons shaped how the team improved the experience, and as of September 30, 2026 the share of conversations that needed a person to help close the deal had fallen by about half.